Where an organization's data is stored can decide whether Claude gets a new GitHub repository to work with from Slack. An organization whose data sits outside the US can't add an entry such as `acme/web` to a Claude Tag Bundle, the object that lists the repositories Claude can write to or only read. The reason is its classification: it falls among the organizations with restricted changes, which can't add repositories. Check this before planning grants through the Claude Tag API (beta; Claude Enterprise organizations only).